**`src/lib/sessions.ts` in the Research Desk solutions**

`src/lib/sessions.ts` contains the `user.define_outcome` kickoff in the solutions to The Research Desk, a hands-on Claude Managed Agents workshop in Anthropic's anthropics/cwc-workshops repository on GitHub. The workshop numbers the code it leaves unfinished as `TODO(workshop-N)` stubs, and this file is the finished answer to TODO 6.

| TODO | File | Contents |
|---|---|---|
| 6 | `src/lib/sessions.ts` | `user.define_outcome` kickoff |